Fewer hallucinated steps, more consistent output and less manual correction were the practical effects of better rule following in one company's model testing. The gap was 10–15%: Claude followed that many more prompt rules than the other models tested, while response times stayed fast. The comparison comes from Gambit Robotics, maker of an AI kitchen device, and is reported in Anthropic's case study "Gambit Robotics builds a real-time sous-chef with Claude."